**Our Claude Code channel has been going for two weeks and people are posting. What comes next in a first-month plan?**

The Claude Code champion kit's thirty-day playbook, which you are free to adapt, covers this in its second half. During Week 3, offer two or three short pairing sessions and gather the most common questions and answers into a pinned FAQ message. Watch for repeat usage: the same colleagues coming back instead of trying Claude Code once and dropping it.

In Week 4, identify a second champion and give your lead or administrator a brief summary of what is working and what is not. You know that week succeeded when people other than you are answering the questions in the channel.